A mobile developer at a catering company is wiring up the "Yes" button that supervisors tap when a colleague has asked for more Claude budget. He already has working code that sets a person's cap and plans to reuse it. In the Spend Limits API for Claude Enterprise, that code calls `POST /v1/organizations/spend_limits`, and setting a limit directly does not transition a pending spend limit increase request. The button should call this endpoint instead:

```text
POST /v1/organizations/spend_limit_increase_requests/{id}/approve
```

Approving writes the same per-user spend limit row that the direct call writes, and it also resolves the request. The difference matters to the colleague, because a request left `pending` blocks a new one. The call needs an Enterprise Admin API key with the `write:spend_limits` scope.